**We run a Python Agent SDK agent for many users on many machines with the Claude Code preset prompt. Can we get better prompt-cache reuse between them?**

Yes, with the optional `exclude_dynamic_sections` boolean on `SystemPromptPreset`, the dict that selects Claude Code's preset system prompt. The preset contains per-user context, for example the auto memory location. Turning the option on takes that context out of the system prompt and places it in the first user message, which improves prompt-cache reuse across users and machines.

```python
from claude_agent_sdk import ClaudeAgentOptions

options = ClaudeAgentOptions(
    system_prompt={
        "type": "preset",
        "preset": "claude_code",
        "exclude_dynamic_sections": True,
    },
)
```

Despite the word "exclude" in the name, the per-user context is moved, not deleted.